A `fallbacks` list passes validation in server-side fallback, the Claude API beta that retries refusals on other models, only when it follows these rules:

- It has three or fewer entries.
- No two entries resolve to the same model.
- Every entry names a permitted fallback model that you can access.
- No entry names the requested model itself.

A violation returns a 400 `invalid_request_error`. Look up the permitted models in `allowed_fallback_models` on:

```text
GET /v1/models/{model}
```